Two trends, more capable models and longer-running agents, mean a larger share of a system's subagents can be turned into skills and tools used by the main agent loop, according to Anthropic. The change can be gradual, since nothing requires converting everything in a single step. This claim appears in Diane Sarkis's article on when to fold subagents into the main agent loop, which Anthropic published on October 22, 2026.